# Reference card: Claude Code environment variables from March 26, 2026

Claude Code versions 2.1.84 and 2.1.85 were both released on March 26, 2026, and four of their changes involve environment variables. They fall into two kinds: variables that you set, and variables that Claude Code provides to a script.

| Variable | Version | Kind | Purpose |
|---|---|---|---|
| `CLAUDE_STREAM_IDLE_TIMEOUT_MS` | 2.1.84 | You set it | Configures the streaming idle watchdog threshold (default 90 seconds) |
| `ANTHROPIC_DEFAULT_{OPUS,SONNET,HAIKU}_MODEL_SUPPORTS` | 2.1.84 | You set it | Overrides effort/thinking capability detection for pinned default models |
| `OTEL_LOG_TOOL_DETAILS=1` | 2.1.85 | You set it | Gates `tool_parameters` in OpenTelemetry `tool_result` events |
| `CLAUDE_CODE_MCP_SERVER_NAME`, `CLAUDE_CODE_MCP_SERVER_URL` | 2.1.85 | Provided to scripts | Identify the server to an MCP `headersHelper` script |

**Scope of the model variables.** The `_MODEL_SUPPORTS` family applies to pinned default models on Bedrock, Vertex and Foundry. The braces expand to one variable each for Opus, Sonnet and Haiku, such as `ANTHROPIC_DEFAULT_SONNET_MODEL_SUPPORTS`. Companion `_MODEL_NAME` and `_DESCRIPTION` variants, added in the same release, change the label shown in the `/model` picker.

**Effect on telemetry.** A dashboard that relied on `tool_parameters` needs `OTEL_LOG_TOOL_DETAILS=1` after an upgrade to 2.1.85, because that release put the field behind the variable.

**Use in helper scripts.** A `headersHelper` script supplies headers for an MCP (Model Context Protocol) server. With the server's name and URL available in its environment, one helper can serve multiple servers.